# A conversation about IAM and short-term keys on Claude Platform on AWS

*Two engineers are planning how a serverless function will call Claude.*

**Dev:** The function won't hold our AWS credentials. Do I create a key in the AWS Console and paste it in?

**Rina:** That gives you a long-lived key. Claude Platform on AWS also supports short-term API keys, generated from AWS credentials. They suit workloads that pass a credential to a separate process: a serverless function, an LLM gateway, or a tool that handles bearer tokens but not SigV4, which is AWS Signature Version 4 request signing.

**Dev:** What produces the token?

**Rina:** One of AWS's token-generator libraries. On GitHub they are `aws/token-generator-for-aws-external-anthropic-js`, `aws/token-generator-for-aws-external-anthropic-python`, and `aws/token-generator-for-aws-external-anthropic-java`. Each picks up AWS credentials from the standard provider chain and returns a time-limited token. The caller sends it as `Authorization: Bearer <token>`.

**Dev:** Could the function just run the library itself?

**Rina:** If it can, it already has SigV4 credentials, and then SigV4 authentication is usually simpler. Short-term keys make sense when the process calling the API is different from the process holding the AWS credentials.

**Dev:** So our issuing service mints the token. Whose permissions count?

**Rina:** Those of the principal whose credentials generate it. That principal needs what API key authentication requires. Start with the same IAM permissions as a principal that signs with SigV4, including two STS actions, `sts:GetWebIdentityToken` and `sts:TagGetWebIdentityToken`. Then add `aws-external-anthropic:CallWithBearerToken`.

**Dev:** And a role that already works with SigV4?

**Rina:** It still needs `aws-external-anthropic:CallWithBearerToken` granted before its tokens meet the requirements.